**Q: What does Anthropic keep when I save an attestation with a comment in Security posture? Is it different on a HIPAA-ready Enterprise plan?**

For each control on the claude.ai Security posture page, Anthropic stores the latest attestation (the recorded statement of how your organization stands on that control) and any comment saved with it. A comment holds up to 2,000 characters.

A HIPAA-ready Enterprise plan doesn't change that: attestations are still stored. The same is true for organizations that use customer-managed encryption keys or zero data retention for Claude Code. The comment isn't exposed through the Compliance API, since neither Activity Feed activities nor the results endpoint include it.